**I've always assumed that better technology simply takes away the limits on making things. Less time, less work, done. Does the Claude Academy creative course agree with that?**

It doesn't. The Production Lens lesson in Claude Academy's AI Fluency for Creative Work course says that technology rarely just reduces or removes production constraints; it rearranges them. Those constraints are Time, Effort and Resources, the baseline costs of making creative work. A tool can lower some costs while raising others, shifting them elsewhere, or introducing new ones. AI supplies the lesson's own case: it shifts effort from execution to direction. For that reason the lesson's audit exercise asks you to weigh a tool's new and shifted costs against its savings instead of counting the savings alone.